To keep requests small, a gardening advice app drops the oldest messages once a chat grows long. In conversations that a backup model had been serving, the first-choice model suddenly started running again right after each trim. The app relies on server-side fallback, a Claude API beta (`server-side-fallback-2026-07-01`) that retries refusals on another model, and on its sticky routing, which sends later requests that set `fallbacks` directly to the model that answered.

Sticky routing matches on how a request begins. The `system`, the `tools` and the opening messages must be the same as before, and the request must name the same model. Removing the earliest messages changes that start. Keeping it intact, and sending from the same workspace, preserves eligibility, since the routing covers one workspace only. Switching to message threads wouldn't help: a request continuing a message thread never starts or uses sticky routing.